"If I connect this, can it move our money?" The question came from the treasurer of a community arts nonprofit, who was reviewing a developer's plan to have an agent pay for online services.

For OnChainDiligence, the answer in its Claude marketplace listing is no. It does not custody funds, it does not hold signing keys, and it does not execute payments. The money, the keys that sign for it and the act of paying all stay somewhere else.

What OnChainDiligence offers agents and developers is three kinds of checking. They can inspect a proposed payment against caller-supplied policy, meaning rules provided by whoever makes the request. They can retrieve signed receipts. They can also independently verify receipt evidence. The nonprofit's developer would therefore supply the policy to check against and would still need a separate means of actually paying.